`settings` is the body parameter of the Set RBAC Group Claude Code Managed Settings endpoint in the beta Claude Code Managed Settings API, which is available to Claude Enterprise organizations only. Its value is a JSON object of Claude Code managed settings, and it is the whole settings document: whatever document was stored for the RBAC Group is replaced by it. The size limit is 1 MiB. Size is measured on the compact JSON form, with non-ASCII characters written as Unicode escapes.

```json
{"settings": {"permissions": {"deny": ["Read(./.env)"]}}}
```